Alerting on a risky change, or normalizing data to the Open Cybersecurity Schema Framework (OCSF), both start from a record of what changed. For the claude.ai page that compares an organization's Claude settings with Anthropic's recommended security controls, the Compliance API provides that record after it has been enabled. The entries that feed such alerts and OCSF mappings are called Security posture events.